**Private Slack channels on the Claude Tag Channels tab**

A private Slack channel gets its page on the **Channels** tab of Claude Tag's admin settings after someone adds Claude to the channel in Slack. Before that, it has no page on which to attach bundles of access. The **Channels Claude isn't in** list doesn't help here, because it shows only public channels that lack a page. For a private channel, the order is to add Claude in Slack first and configure the page afterward.